Drivers at Luis's delivery fleet fill in printed damage sheets by pen, ticking boxes and leaving some lines empty. An office assistant retypes each sheet, and Luis wants a script to do it from scans.

Claude can transcribe forms that combine typed and handwritten text, a mix common in insurance and report forms. The Claude Cookbook, using the Anthropic Python SDK with `claude-opus-5-5`, sent a JPEG of a vehicle incident report form with a short prompt:

```python
message_list = [{"role": "user", "content": [
    {"type": "image", "source": {"type": "base64", "media_type": "image/jpeg", "data": form_base64}},
    {"type": "text", "text": "Transcribe this form exactly."},
]}]
```

Here `form_base64` is the scan encoded as base64 text. The output kept headings such as "INJURIES", filled-in values such as "Red car t-boned blue car", checked boxes as ■, unchecked boxes as □, and blank lines as underscores. One line read "Was anyone injured? □ Yes ■ No". Luis can send his sheets with that same prompt.